A comment from Claude says that Approvals did not run, and the pull request can be merged only by someone allowed to bypass the required check. One situation that leads here, under an enforced policy in `.claude/approvals.yml`, is a file that moved between a location the rules cover and one they leave uncovered. The bypass permission is needed only if GitHub requires the check. This is how Claude Approvals handles a move across the boundary between covered and uncovered paths.